**Why don't my Claude connector usage rows say which product they came from?**

*I called Get Connector Usage for our organization and no row has a `product` field. Is my response broken?*

The response is fine. In the beta organization analytics endpoint `GET /v1/organizations/analytics/connectors`, `product` is an optional field that names the product behind a row's activity, and it appears only when the request grouped by `product`. Add `group_by[]=product` to get it:

```bash
curl -G https://api.anthropic.com/v1/organizations/analytics/connectors \
    -d 'group_by[]=product' \
    -H 'anthropic-version: 2026-10-21' \
    -H "Authorization: Bearer $ANTHROPIC_API_KEY"
```

The endpoint is available to organizations on a Claude Enterprise plan, and the API key needs the `read:analytics` scope.